`anthropic.lib.streaming.MessageStream` is the class that identifies an object from the `client.messages.stream()` helper in version 1.x of the `anthropic` Python SDK. Its async counterpart, in the same module, is `AsyncMessageStream`.

```python
from anthropic.lib.streaming import MessageStream

from_helper = isinstance(x, MessageStream)
```

`anthropic.Stream` still has a use, but a narrower one: keep a check against it only where the value really is a raw stream returned by `create(stream=True)`. It does not match helper objects on 1.x.